ECDSA P-384 is the key type to use when you create a new certificate authority (CA) for a Claude Enterprise MCP tunnel. P-384 is one of three named curves that the CA requirements accept for ECDSA keys, the other two being P-256 and P-521. An existing ECDSA CA on any of those three curves meets the curve requirement, and a key on some other curve does not.